Finding paths by pattern in Anthropic's beta Managed Agents API yields a list of matches with the newest at the top. The search expression uses doublestar glob syntax, as in `**/*.go`, and it may be absolute only if the runner's configuration allows absolute patterns. This lookup is the job of the `glob` tool in the `agent_toolset_20260401` toolset, which receives the expression in its `pattern` input.

```json
{ "pattern": "**/*.go" }
```